# How to activate External Storage on the Claude API with curl

Use these steps when your organization has pending External Storage, meaning a bucket in its own cloud account that receives inference data from Anthropic, and you want the Claude API to verify it and make it available. The method for this is Activate External Storage, which is in beta.

**1. Find the ID.** The method has a single path parameter, the string `external_storage_id`. An External Storage ID begins with `estrg_`, as in `estrg_01SDCCSbTxrXDpWc1phhtcfK`. One exception applies: when you go through Claude Platform on AWS and the storage has `provider_config.type` equal to `aws`, the bucket ARN serves as the ID. The command below is for `api.anthropic.com`, so put the `estrg_` ID in `EXTERNAL_STORAGE_ID`.

**2. Choose the headers.** The method accepts `anthropic-version`, an optional string, and `anthropic-beta`, an array of `AnthropicBeta` values. The example request sets them to `2026-10-21` and `efs-2026-10-01`.

**3. Send the request.** The route is `POST /v1/organizations/external_storage/{external_storage_id}/activate`, and the call has no body:

```bash
curl https://api.anthropic.com/v1/organizations/external_storage/$EXTERNAL_STORAGE_ID/activate \
    -X POST \
    -H 'Content-Length: 0' \
    -H 'anthropic-version: 2026-10-21' \
    -H 'anthropic-beta: efs-2026-10-01' \
    -H "Authorization: Bearer $ANTHROPIC_API_KEY"
```

The command declares the empty body with `Content-Length: 0` and passes the key from `ANTHROPIC_API_KEY` as a bearer token in the `Authorization` header.

**4. Read the result.** A 200 response holds a `BetaExternalStorage` object describing the storage.